**Which plan for Claude's Small Business plugin? Desktop app only?**

You need one of five plans: Pro, Max, Ultra, Team or Enterprise. Any of them lets you add the Small Business plugin, the bundle of skills and connectors that puts Claude to work across tools such as your accounting, payments, email and calendar. It isn't limited to the desktop app either. The plugin can be added in Claude on the web or in the Claude desktop app, so pick whichever of the two you already work in. To find it, select Customize in the left sidebar, then Plugins, then Discover.